A craft-brewery atlas has thousands of listings that lack opening hours. A script currently loops through them, sending one web research request to Claude and waiting for the answer before starting the next. The developer assumed that tools which browse the web need a live request.

They don't: all server tools on the Claude API, the tools that the API runs itself such as web search, web fetch and code execution, support batch processing. Inside a batch, the agentic loop in which the API executes Claude's tool calls works just as it does for synchronous requests, with a higher per-turn iteration limit.

Enriching a dataset with information from the web is a common batch workload, along with checking a large set of documents against current sources and running analysis code over many files. A result that reaches the iteration limit ends with `stop_reason: "pause_turn"` and can be continued with a follow-up request.